`.claude/settings.json`, saved at the top of a repository and committed, is a team's shared Claude Code settings file. Everyone who clones the repository gets the same permissions, hooks and plugin marketplace from it. One condition applies to part of the file: allow rules and `extraKnownMarketplaces` entries take effect only after each person trusts the folder itself, while deny and ask rules apply in every session.